An old build server at a dental supplies wholesaler still runs Python 3.8, and a developer plans to prototype a support chat assistant there, with the API key pasted straight into a script.

Both details differ from what Anthropic's customer support chatbot guide for Claude Platform expects. Following that guide requires Python 3.10 or later, so the prototype needs a newer interpreter first. It also requires a Claude API key set as the `ANTHROPIC_API_KEY` environment variable.

Three Python packages complete the setup, and one command installs them:

```bash
pip install anthropic streamlit python-dotenv
```

Once Python is at 3.10 or later, `ANTHROPIC_API_KEY` is set, and `anthropic`, `streamlit` and `python-dotenv` are installed, the developer has met every prerequisite for building the Claude chatbot.